When a warehouse scheduling agent stopped mid-task, its developer added a fake user message saying "please continue" and invented a result for the unanswered call. Neither is needed with the advisor tool on the Claude Messages API (beta), through which an executor model consults an advisor model.

If a response ends with `stop_reason: "pause_turn"` and an advisor call is pending, append the assistant message unchanged, `server_tool_use` block included, and resend with the same advisor tool and beta header. In the Python SDK, where `tools` still holds the `advisor_20260301` definition:

```python
while response.stop_reason == "pause_turn":
    messages.append({"role": "assistant", "content": response.content})
    response = client.beta.messages.create(
        model="claude-sonnet-5",
        max_tokens=16000,
        betas=["advisor-tool-2026-03-01"],
        tools=tools,
        messages=messages,
    )
```

The API runs the waiting advisor call, and the executor's turn continues in the new response. The loop is there because a resumed turn may pause again. Requests that enable Resumable Messages (beta) continue with a resumption token instead.